**Q: In the synthetic test data notebook, how does Claude tell my template apart from the instructions around it?**

Tags do the separating. The Claude Cookbook's Python notebook for generating synthetic test data builds a meta-prompt (instructions asking Claude to write a test case for your prompt) that opens with your template inside `<Prompt Template>` tags. It then explains that the template's "variables" are placeholders to be filled in later, and lists their names inside `<variables>` tags:

```
<Prompt Template>
{{PROMPT_TEMPLATE}}
</Prompt Template>
Your job is to construct a test case for the prompt template above. This template contains "variables", which are placeholders to be filled in later. In this case, the variables are:
<variables>
{{CONSTRUCT_VARIABLES_NAMES}}
</variables>
```

Your template replaces `{{PROMPT_TEMPLATE}}`, and the newline-joined variable names replace `{{CONSTRUCT_VARIABLES_NAMES}}`.